Handing a technical problem to another team does not hand over the customer: the relationship stays with support. Checking on progress is also support's job, and it should take the initiative instead of waiting to hear from the team that received the escalation. These two expectations are the fifth and sixth best practices in the customer-escalation skill of Anthropic's customer-support plugin.